**Finding out which tool Claude wants and with what input**

To execute a tool for Claude, an application needs to know which tool was requested, what input to give it, and which request it is answering. Execution happens in the application's own code, for example a Python function called `run_tool` that you write. All three pieces of information come from the tool use block in the Claude API response, as `tool_request.name`, `tool_request.input` and `tool_request.id`.

```python
run_tool(tool_request.name, tool_request.input)
```